An engineering manager wants Claude to look over every pull request her team opens. Nobody on the team wants to write YAML for it or own another file in the repository, and review is the only job she has in mind.

Code Review fits that need. It provides automatic review on every pull request, with no workflow to write and no workflow file to maintain.

Claude Code GitHub Actions is the related but separate option. It runs Claude Code through the `anthropics/claude-code-action` step and is configured with workflow files in the repository. It suits other goals: responding to `@claude` mentions in issue or pull request comments, turning issues into pull requests, fixing bugs from a comment, or running a prompt automatically on a GitHub event. Since this manager wants only automatic review, she chooses Code Review.